Prompt caching holds first place among Claude Platform cost levers, ahead of trimming, batching or changing models. Repeated context is billed as cache reads instead of as uncached input. Anthropic measured it on two agents. A research agent's cost shrank by a factor of 4.8 to 7.2, and a small triage agent's cost dropped by 83% to 86%. No quality was given up, and responses came back faster.